How many files a user attached in one Office agent turn, and how large they were together, can be read from the custom OpenTelemetry collector as long as that user signed in with a Claude account; Bedrock, Vertex AI and gateway deployments leave it out. Images, documents and other attachments are tallied in `file.upload.image_count`, `file.upload.document_count` and `file.upload.other_count`. The overall number is `file.upload.count` and the combined size is `file.upload.total_bytes`. The span holding this summary is the turn's root, `agent.query`.